It is early February 2027, and an IT generalist at a marketing agency has tested every Claude model that staff use through Microsoft Foundry. For one model that the designers need, the diagnostic report keeps showing a `no_verdict` line, so the test of the provider's review doesn't pass.

The deadline concerns Auto mode in Claude Desktop on 3P (Claude Desktop with a third-party inference provider), where a safety check reviews Claude's actions. Claude Code's built-in check ends on February 16, 2027, at 10 AM Pacific Time (18:00 UTC). If the provider doesn't review actions for a needed model by then, the administrator should turn off **Allow Auto mode**, whose key is `autoModeEnabled`.

That removes Auto mode from both the Claude tab and the Code tab. It takes effect for each user once they quit and reopen Claude Desktop, so she should tell staff to restart the app.